**Why computer use shipped as a research preview**

Computer use in Claude Cowork and Claude Code, the capability that lets Claude point, click and navigate a user's screen, was released early as a research preview. Anthropic said it chose to share it at that stage because it wanted to learn where the capability works and where it falls short. The company compared this to how it had handled Claude Cowork itself.